During a test of a tutoring platform, the tutor begins showing slides but nothing appears in the student's browser. The engineer realizes that she wrote code for the presenter and none for the viewer. Receiving a screen share in the Zoom Video SDK for Web is event-driven, so the viewing side must listen for the `active-share-change` event on the client.

```javascript
client.on('active-share-change', async (payload) => {
  if (payload.state === 'Active') {
    await stream.startShareView(canvas, payload.userId);
  } else {
    await stream.stopShareView();
  }
});
```

When `payload.state` equals `'Active'`, the handler calls `startShareView` with a canvas and the `userId` from the payload. For any other state it calls `stopShareView()`. The `stream` is the media stream that `client.getMediaStream()` returns after the session has been joined, and the handler is `async` so that both calls can be awaited.